Session transcripts in Claude Managed Agents stay stored until you delete them, since a session is a stateful resource. On zero data retention (ZDR), the webhooks feature is listed as not eligible, unless the setup is self-hosted Managed Agents under Legacy ZDR. Developers can use these webhooks on the Claude API or on Claude Platform on AWS, with beta status on both, and the beta header is `managed-agents-2026-04-01`.